# Decision guide: why has Claude stopped answering in Slack?

When Claude Tag goes quiet, work out how far the silence reaches, then read the thread for notices.

## Question 1: Is Claude silent in more than one thread?

**A whole workspace or channel is silent.** Most problems of that size come down to the Claude app's authorization or configuration.

**One thread is silent and Claude answers normally everywhere else.** A setting isn't the cause. The thread is muted, or the session that Claude runs for that thread is stuck. Go to question 2.

## Question 2: Did Claude post a notice in the thread?

| What the thread shows | What happened | What to do |
| :- | :- | :- |
| A notice beginning `:mute: Claude is muted in this thread` | Someone selected the thumbs-down button under one of Claude's replies, which mutes the thread. The session isn't stuck. | Send `@Claude !unmute` in the thread, or @-mention Claude there. |
| A notice ending `stopped Claude's response in this thread. Mention @Claude to pick up again.` | Someone selected **Stop** on the working indicator. The session is intact. | Mention Claude to continue the session. |
| A working indicator under the request, no reply, and neither notice | The thread's session is stuck. It has posted neither an answer nor an error. | Deal with that session alone. |

In the last case the fault is confined to a single session, so workspace-level fixes don't apply. You can start a new thread and restate the request, or send `@Claude !restart` as a last resort, since it abandons work in progress for good.